Checking a change to the Anthropic Terraform provider for breaking behavior requires a second checkout to compare against. Working from the root of anthropics/terraform-provider-anthropic, a contributor adds a worktree of the targeted branch, which is `origin/main` in this example:

```sh
git worktree add ../base origin/main
```

With that base in place, and with Go and Terraform 1.15 or later installed, the contributor passes `seeds.json`, the base path, and the repository root to tfcompat:

```sh
go run -C tools/tfcompat ./cmd/tfcompat -seeds "$PWD/tools/tfcompat/seeds.json" "$PWD/../base" "$PWD"
```